**I come from plotting libraries, where y goes up from the bottom. When Claude calls the Claude Cookbook's zoom tool on a chart image, which way do its coordinates run?**

The y direction is the opposite of a plot axis. The zoom tool lets Claude ask for a magnified crop of an image, and Claude names the region as pixel coordinates (x1, y1)–(x2, y2). The origin (0, 0) is the top-left corner, x increases to the right, and y increases downward.

A request for (0, 0)–(200, 100) therefore covers a region 200 pixels wide and 100 pixels tall in the top-left corner. These values are absolute pixels in the image Claude saw, not 0–1 fractions or the chart's data values. The Python notebook, which runs on claude-fable-5, resizes the image before upload so the coordinates map 1:1.